Two weeks into his first job, a junior developer hears colleagues argue about whether to record more logs or more metrics, and he cannot follow. He wants to understand the ideas underneath before he touches any tracing code.

The Honeycomb plugin in the Claude plugin marketplace includes a skill aimed at that stage, `observability-fundamentals`. It covers the first principles of observability, and its listing names five topics: wide events, high cardinality, the core analysis loop, events vs metrics vs logs, and how instrumentation connects to debugging.

His colleagues' argument falls under the fourth topic, the comparison of events, metrics and logs. The fifth addresses what he will ask next, namely how the instrumentation he adds relates to finding bugs later. Hands-on SDK setup belongs to a different skill in the same plugin, `otel-instrumentation`.